**Q: Tensors and huge tables won't fit in a model's context. Where does MCP discuss passing them to tools?**

Take it to the Scientific Computing Interest Group of the Model Context Protocol (MCP) community, which lists "arrays and numerical datasets" among its in-scope topics. That topic covers conveying arrays, tensors, tabular data, and datasets that are too large for a model's context. It also includes how such payloads are referenced and how they get passed to tools, which is the part of the problem you are asking about. The group explores use cases for MCP in scientific and engineering workflows and looks for gaps that could justify an extension or protocol improvement, so a concrete account of your oversized data is useful input.